**Decision guide: which April 2026 Claude Code build changes apply to an installation?**

Several release notes from April 2026 depended on how Claude Code was built, installed, or downloaded. These questions sort them out.

**Is it a native build on macOS or Linux, at 2.1.117 or later?** Then file search changed. Release 2.1.117 (April 22, 2026) replaced the `Glob` and `Grep` tools with embedded `bfs` and `ugrep`, reached through the Bash tool. Searches became faster and needed no separate tool round-trip.

**Is it Windows, or was it installed through npm?** That replacement did not apply. Release 2.1.117 left Windows and npm-installed builds unchanged in this respect.

**Does any tooling assume that the CLI runs bundled JavaScript?** Revisit it. With 2.1.113 (April 17, 2026), the CLI began spawning a native Claude Code binary, which was delivered through a per-platform optional dependency.

**Does a proxy or script name the download location?** From 2.1.116 (April 20, 2026), both Claude Code and the installer used this address in place of the older `storage.googleapis.com` claude-code-releases URL:

```
https://downloads.claude.ai/claude-code-releases
```

**Are forked subagents wanted on an external build?** Release 2.1.117 made them available there behind an environment variable:

```bash
export CLAUDE_CODE_FORK_SUBAGENT=1
```

| Change | Version | Condition |
|---|---|---|
| Native binary spawned by the CLI | 2.1.113 | Per-platform optional dependency |
| New download address | 2.1.116 | Claude Code and installer |
| `bfs` and `ugrep` search | 2.1.117 | Native macOS and Linux builds |
| Forked subagents | 2.1.117 | External builds, variable set |